**What am I actually supposed to do with the AI during "Creating Your Loop Scenario"?**

This exercise from Claude Academy's Teaching AI Fluency course has three tasks. Begin by discussing with the AI the need to shift from the Delegation-Diligence loop, which sets strategic direction, to the Description-Discernment loop, which covers iterative, moment-to-moment interaction. Next, work with the AI to create elements that help your students explore how their descriptions of Product (what is created), Process (how it is approached), and Performance (how human and AI interact) evolve through Discernment and iteration. Finally, plan how students will document the way their shared context with AI develops.